**What a server keeps when it is bundled in a Claude Code plugin**

An author packaging a Model Context Protocol (MCP) server for Claude Code may wonder whether bundling limits its environment or its connection type. The environment variables available to a hand-configured server are equally available to the bundled one. The choice of transport spans WebSocket, HTTP, SSE and stdio, with the caveat that what a given server supports may differ. Both points hold for plugin-provided MCP servers, the servers a plugin starts when it is enabled.